During a previous software launch, a retail chain's learning manager recruited store-support volunteers, then gave them access on the same morning as everyone else. They couldn't answer anything, and most drifted away.

For Claude Cowork, the Claude product that executes delegated multi-step tasks, these volunteers are called champions: enthusiastic adopters who drive adoption among peers. They need preparation before launch. She should give them early access so that they build fluency first, then equip them with talking points on three things: how Claude Cowork differs from Chat (delegating a task versus prompting back and forth), who to contact for help, and how to report issues.

Two further steps address the drift she saw last time. Champions should have a dedicated communication channel for sharing wins, tips and common questions, and the organization should recognize and reward their contributions.